Which Claude Managed Agents endpoint receives the model choice, system prompt, tools, MCP servers and skills? At creation it is `POST /v1/agents`, where they are the top-level fields `model`, `system`, `tools`, `mcp_servers` and `skills`. When the agent exists and its behavior needs adjusting, the endpoint is `POST /v1/agents/{id}`, and no new agent is created. Agents defined as files and synced with `ant apply` are changed by editing the file and re-running, because an outside update causes the next `ant apply` to refuse to run.